`fallback_has_prefill_claim` is a field in a refusal's `stop_details` under fallback credit, the Claude Messages API beta (`fallback-credit-2026-07-01`) for cheaper retries on another model. A value of `true` means the retry can continue the partial response. To do so, append the refused `content` to `messages` as a single assistant message and send the fallback credit token. The fallback model resumes from that point, and server tools that ran before the refusal are not run again.